Half of Tomás's team moved from the terminal to the Code tab in the Claude Desktop app, and their activity vanished from his usage dashboard. The developers insist they work as much as before.

The dashboard's filter explains the gap. Claude Code stamps its OpenTelemetry data with a `service.name` resource attribute, and the default depends on where the session runs. Terminal sessions report `claude-code`. Local, SSH and WSL (Windows Subsystem for Linux) sessions started from the Code tab in the Claude Desktop app report `claude-code-desktop`.

Tomás's panels match only `service.name = claude-code`, so they drop the Code tab data. He adds `claude-code-desktop` to that filter, and makes the same change in any collector pipeline that filters on the service name. Both kinds of session are then captured.